Testing a remaining install is the step that comes just before you stop a departing install of a Claude Enterprise MCP tunnel. A member of your organization finds the connector in their connector settings in claude.ai, clicks **Connect** to sign in, and asks Claude to use one of the connector's tools. Repeat until the `mcp-proxy` log of a remaining install shows `request completed` with status `200` or `202`. The test can be skipped only if calls already fail on every install.